**Sharing a screen in the Zoom Video SDK for Web: video element or canvas**

Whether a screen share should use a video element or a canvas is answered by a boolean in the Zoom Video SDK for Web, returned from `isStartShareScreenWithVideoElement()`. The share begins with a `canvas` argument and optional `options`, passed to `startShareScreen`. A temporary halt uses `pauseShareScreen()`, picking up again uses `resumeShareScreen()`, and ending the share uses `stopShareScreen()`. Each call is made on the `Stream` object that `getMediaStream()` provides after the session is joined.

```typescript
const stream = client.getMediaStream(); // after join
stream.startShareScreen(canvas, options);
stream.stopShareScreen();
```